To guess whether Claude wanted a function run, a warehouse software engineer had been scanning reply text for phrases like "let me check". The trick was unreliable in her Python inventory assistant, which calls Claude on Amazon Bedrock with tools, the functions that Claude can ask her code to execute.

No guessing is needed. Every Claude response on Bedrock carries a stop reason, a value that states why Claude stopped generating. In Python she reads it from the response as `response["stopReason"]`. The value `"tool_use"` says that the model wants to call a tool, while `"end_turn"` says that it finished its response naturally. Her code can branch on that value:

```python
if response["stopReason"] == "tool_use":
    ...  # run the tools, then send the results back to Claude
```

The key on the Bedrock response is spelled `stopReason`, in camel case.